When a Claude Managed Agents (beta) session is missing tools that its agent defines, check whether the create request supplied a partial tool list. Per-session overrides are replacements, and no merging with the agent's configuration takes place. A developer who wanted to add one tool and sent only that tool has replaced the others. The correct request names every tool the session should have, existing and new, in the `tools` field of the `agent_with_overrides` object passed as `agent`.